**Finding the likely cause when an endpoint starts failing in production**

An engineer facing a live failure can state what broke and when, say where to look, and ask for the most probable explanation. All of that fits in one message: `the checkout endpoint started returning 500s an hour ago. check the logs, recent deploys, and config changes, then tell me the most likely cause`. The tool that takes this request is Claude Code, and its prompt library files the example under "Investigate a production incident."